**The provider API key and connection URL in driver output**

The provider API key and the session connection URL are two values that a driver handles when the beta browser toolset of the Claude Python or TypeScript SDK runs on a hosted browser, meaning a browser supplied by a service. Neither value belongs in logs, in tool results, or in error text. The key is plainly a credential. The connection URL gets the same treatment because a key can be part of it.